A tester wants to see a carrier's demo shop as an existing customer and then as someone who hasn't signed up, and she has noticed that the add-to-cart button route doesn't cover plans. The telecom example (ACME Mobile) in Anthropic's anthropics/commerce-agents repository sets all this in `api/main.py`.

That file defines two demo profiles: `demo-user` is the subscriber and `demo-user-2` is the prospect. Memory is in-process and seeded from `data/memory-seed.json`. The add-to-cart button route is limited to devices and add-ons, which accounts for what she saw with plans. The file also serves `GET /api/account` for the storefront chrome.

The merchant side has its own file. `api/merchant.py` provides the overview's `today_snapshot` and the portal's `/base` read, so questions about those portal reads lead there.